# Questions and Answers: Who Claims What About Claude as an Agent Model

**What does Anthropic itself say about Claude's standing?**
On its AI agents solutions page, Anthropic labels Claude the "Leading model for AI agents." It claims that in agent scenarios spanning customer support to coding, Claude is more advanced than other AI agents. No model version is attached to that statement.

**What does "AI agents with a human touch" mean?**
The phrase is Anthropic's heading for a claim about manner. The company says that true collaboration between AI agents and users comes from Claude's conversational style.

**Does any customer describe what working with a specific model is like?**
An unnamed customer on the same page does so for Claude Fable 5.2: "It understands the intent behind every prompt I've given it." This customer reported never having to say "No, I meant…" to the model. Projects that had been pushed along with other models for weeks were finished and approved by teammates in a few days, and the humans reviewing the model's code had less to say.

**Is there an account from outside software work?**
Another unnamed customer gave a credit committee review as an example of a long, multi-step task for Claude Opus 5.6. In one of that customer's eval tasks, a one-line prompt led the model to read the full amendment chain of a loan, including one amendment that had been filed only as an exhibit.

**How did Claude Opus 5.6 compare with Opus 5.5 on that task?**
By the customer's account, Claude Opus 5.6 caught the places where the company's filings disagreed with the credit agreement, and Opus 5.5 missed those details. The comparison comes from that single eval task.